# Falling back to bearer authentication on a Claude Desktop gateway

Bearer is the scheme that Claude Desktop uses for an inference gateway when the configuration names none, and it is also what applies when the retired automatic value remains in place after October 7, 2026, 12:00 PM Pacific Time. In that case the app additionally reports the value as invalid. Two fixes exist: change the value to `"bearer"`, or delete the key. The setting in question, deprecated by v1.40609.0 (2026-08-27), is `inferenceGatewayAuthScheme: "auto"`.